To estimate how often its scheduling assistant goes online, a roofing contractor's app counts the links in each reply. The totals are unreliable, and the developer wants a real figure.

The Claude Messages API reports it directly. When a response that uses the web search tool is streamed, a `message_delta` event arrives near the end, just before `message_stop`, and carries the closing `usage` object. Inside it, `server_tool_use.web_search_requests` counts the searches that were made. Anthropic's New York weather example, run on `claude-opus-5-6`, ends with this object:

```json
{"input_tokens":10682,"cache_creation_input_tokens":0,"cache_read_input_tokens":0,"output_tokens":510,"server_tool_use":{"web_search_requests":1}}
```

That reply involved one search, 10682 input tokens and 510 output tokens, with both cache fields at 0. The developer can drop the link counting, wait for `message_delta`, and store the search count and token figures from its `usage`.